**Absolute path to a hook script in my project: do I quote `${CLAUDE_PROJECT_DIR}` or not?**

It depends on the form of the Claude Code command hook. `${CLAUDE_PROJECT_DIR}` is the placeholder for the project root, and it lets you give the script a full path, which is the recommended practice.

In exec form, the path needs no quoting:

```json
{
  "type": "command",
  "command": "${CLAUDE_PROJECT_DIR}/.claude/hooks/run-tests-async.sh",
  "args": []
}
```

In shell form, put double quotes around the path. Inside JSON those quotes have to be escaped:

```json
{
  "type": "command",
  "command": "\"${CLAUDE_PROJECT_DIR}/.claude/hooks/run-tests-async.sh\""
}
```

The rule in short: leave it bare for exec form, and double-quote it for shell form.